Clones keep failing for Mei's game studio. Their git server accepts only SSH connections, yet the Claude Code cloud sessions running on the studio's build machines arrive with `https://` source URLs.

Mei operates a self-hosted environment, a public beta on Team and Enterprise plans, in which a process called the runner executes sessions on her hosts. Its `--git-ssh-rewrite <host>` flag exists for SSH-only git hosts. Before cloning, the runner turns `https://<host>/...` source URLs into `git@<host>:...`.

```bash
claude self-hosted-runner \
  --environment-secret-file /etc/runner/secret \
  --git-ssh-rewrite git.studio.example \
  --git-ssh-rewrite assets.studio.example
```

The flag is unset by default and can be repeated, as shown here for two hosts. It is flag only: no environment variable matches it, so Mei can't configure it through her container's variables and must add it to the command.